A family-history site turns census records into short life stories through the Claude API. Its developer is weighing a paid speed option and wants an opinion before anything changes, so she types:

```
/claude-api latency-optimize is fast mode worth it for us?
```

The subcommand treats this as a question. It reads her code and logs, edits nothing and starts no workflow. The first sentence of its reply says whether fast mode is likely worth measuring for this code, and why; it gives no verdict on something that hasn't been timed. Cost sits beside gain. One sentence names at most two other changes, and for fast mode that means an option with no added cost that moves the same part of the wait, namely fewer output tokens. The reply closes with one priced offer to measure. The question of a cost limit arises only if she accepts.